A middle school principal has watched good teachers wear down under paperwork and preparation, and he wonders whether anyone who has actually taught has built something to lighten that load.

MagicSchool, an AI copilot for educators and students that uses Claude, was founded by Adeel Khan, a career teacher. Khan names the problem directly: "Educators experience burnout at higher rates than any other profession." Anthropic's case study on MagicSchool adds that this burnout affects the quality of education students receive, as well as the teachers themselves.

The company's answer is to use AI to save teachers time on administrative tasks and prep work. The purpose of that saved time is to let teachers focus on student interaction, which is the part of the job the principal wants to protect.